**New workspace or old one for your key?**

Picture two Claude Platform workspaces, one in use for months and one just created, and an administrator deciding where to attach a customer-managed encryption key (CMEK) with the Admin API. In the older workspace, the existing data would remain under Anthropic's key even after the attachment. That makes the new workspace the ideal choice. Whichever is picked, it has to be a workspace that retains data, and the attachment is irreversible.